**Q: Zero-byte file in a Claude MCP upload. Still return a URL?**

No. With the experimental `io.modelcontextprotocol/files` extension, your server returns no upload target (the URL that receives the bytes) for a file whose `size` is 0. Targets are for files with a `size` above 0 and no `data`.

If your tool's schema requires `digest`, the SHA-256 of the file's bytes, check it for the empty file. When it doesn't match, return a result with `isError: true`.

If no file in the call needs a target, skip the upload request. Run the tool on that call and return its result.